A content lead at a logistics company reads through her team's dashboard and finds the same object called a "shipment" on one screen and a "consignment" on the next, along with long, stiff sentences. She needs a standard to review the text against.

The ux-copy skill in Anthropic's Design plugin sets five principles for interface text:

1. **Clear**: say exactly what you mean, with no jargon and no ambiguity.
2. **Concise**: use the fewest words that convey the full meaning.
3. **Consistent**: use the same terms for the same things everywhere.
4. **Useful**: every word should help the user accomplish their goal.
5. **Human**: write like a helpful person, not a robot.

Her two names for one object break the Consistent principle, and the long, stiff sentences fall under Concise and Human. She can pass the text to `/ux-copy` for review.